**Fewer groups than the organization has**

*I expected `include_inherited=true` on a Claude workspace to mirror the organization's rate limit list exactly, but one model group is missing. Bug?*

Probably not; the listing is filtered. With `include_inherited=true`, the Rate Limits API includes a group when two things hold: the group applies to the workspace, and the organization has a value for it. Overrides play no part, so a group the workspace never customized still appears.

For a model group, "applies" means the workspace can access at least one of its models. Take a group listing `claude-opus-5-5` and `claude-opus-5-6`: access to either model brings the entry in, and access to neither leaves it out. Since your missing group does have organization-level values, check whether the workspace can access any model in its `models` array.